Mei maintains a Windows tool that lets factory supervisors watch remote line inspections. Whenever video plays, the app feels sluggish. Her code takes each incoming frame and converts it for display in the same place that draws the interface.

The tool uses the Zoom Video SDK for Windows, which gives raw video frames in the YUV420 format. The video-sdk/windows skill of the Zoom plugin for Claude, a partner-built plugin in anthropics/knowledge-work-plugins, names the cause of poor performance as YUV conversion on the UI thread. It offers two solutions.

The first is to use the Canvas API, in which the app subscribes a user's video canvas to a window with `user->GetVideoCanvas()->subscribeWithView(...)`. The second is to keep the conversion but move it to a worker thread, off the UI thread. The skill's guides `concepts/canvas-vs-raw-data.md` and `examples/raw-video-capture.md` cover choosing a rendering approach and processing YUV420 frames.